**Getting an email when a Claude Console Workspace reaches a spend amount**

To be told by email once spending in a particular Claude Console Workspace hits a chosen amount, start at platform.claude.com/settings/workspaces and select that Workspace. A panel opens, and clicking "Spend limits" there shows the spending options. Look for the Email notification heading, where the item that creates the alert is "+ Add notification".